**Q: I noticed a server in the MCP Registry with a security vulnerability. I thought vulnerable servers were delisted. Why is it still there?**

Security vulnerabilities are not grounds for removal from the official Model Context Protocol (MCP) Registry. The registry's general approach is to stay open and push moderation to subregistries, which are downstream registries such as the GitHub MCP Registry that may have their own policies. As a result, a vulnerable server can remain listed at `registry.modelcontextprotocol.io` without breaking the moderation policy. Malware is handled differently and is removed whatever the intentions behind it. When you choose a server from the official MCP Registry, assume minimal-to-no moderation, since a listing does not mean the server is free of vulnerabilities.